**Do Claude API webhook events include the full object that changed?**

*New to this. When an `agent.updated` webhook arrives from the Claude API, will it contain the agent's configuration or a list of what changed?*

No such fields are defined. In the Claude API's beta webhooks, the `data` objects for agent, deployment, deployment run, environment and session events are made of string identifiers. Each has `type`, the ID of the resource that triggered the event, `organization_id`, `workspace_id` and the deprecated `id`. For `agent.updated`, the full list is `type`, `agent_id`, `organization_id`, `workspace_id` and `id`. An environment event has the same layout with `environment_id` in place of `agent_id`. Write your handler on the basis that the data says which resource the event concerns and which organization and workspace it belongs to.